An editor at an industrial equipment maker publishes for two groups, plant engineers and purchasing managers. The engineers complain when basics are explained, and the buyers get lost in abbreviations. The brand-review skill, in the marketing plugin of Anthropic's knowledge-work-plugins repository, treats this as industry jargon management and calls for four things. First, define which technical terms the audience understands without explanation. Second, list the jargon that should always be defined or replaced with plain language. Third, specify which acronyms need to be spelled out on first use. Fourth, keep an audience-specific glossary for terms that mean different things to different readers. With brand guidelines configured, the skill's review asks whether the jargon level suits the target audience and whether acronyms are defined on first use.